Blocking a tool call on the Python SDK's beta tool runner for the Claude API can be done in two ways. One puts the check in the tool function itself, so that it reports a decline and skips the work. The other exits the loop: `break` prevents execution but leaves Claude's call pending, which is why `runner.close()` should come before you leave. A third idea fails, namely supplying your own results from the loop, because the function executes even after this take-over:

```python
runner.append_messages(message, tool_results)
```